Two artifacts on claude.ai can come to represent a single design system after the closure of standalone Claude Design. It happens when the old design system moves to an artifact, either before or after you publish a fresh one from Claude Code. The fresh one comes from your answer during `/design-sync`: asked where to sync, you skipped the moved artifact's link and asked for a new Design System artifact.